Cost per completed task is one way to tie spend on a Claude API workload to an outcome, while commits and pull requests serve that purpose for developer teams. Anthropic offers these as examples of measuring return on investment (ROI) by linking what is spent to what results. The approach was an agenda item for the November 12, 2026 webinar "Claude in Microsoft Foundry: control the cost, prove the value."